Before a pilot with `claude-opus-5-6`, the engineer behind a farm co-op's crop-advice bot lists what her middleware does around the OpenAI Python SDK. It attaches credentials, slows down as capacity runs low, notes when capacity resets, and waits when told to retry. She expects to rewrite all of it for Claude.

Those parts can remain. Anthropic's OpenAI SDK compatibility layer, which lets OpenAI client code test the Claude API, fully supports six of the headers involved. `x-ratelimit-remaining-requests` and `x-ratelimit-remaining-tokens` work for slowing down, `x-ratelimit-reset-requests` and `x-ratelimit-reset-tokens` for resets, `retry-after` for waiting, and `authorization` for credentials. The key she supplies must be a Developer API key from the Claude Console in place of the OpenAI key.

One area does need changes: `x-ratelimit-limit-requests` and `x-ratelimit-limit-tokens` are not returned, and those limits appear in `x-ratelimit-requests` and `x-ratelimit-tokens`.